An admin who wants a record of chat sharing activity in their organization can get one on a Claude Enterprise plan. Members share chats on claude.ai by inviting people by email or, where allowed, by opening a chat to anyone at the organization who is signed in and has the link. To review sharing activity, the Enterprise admin exports the organization's audit logs.